Claude can reach a private authorization server once the MCP tunnel has a route to it. With a route named `auth`, Claude's token calls can go to `https://auth.abc123.tunnel.anthropic.com/oauth/token`, which is what a Claude Enterprise Owner enters as **Token endpoint** in the Tunnel OAuth configuration. How the client is obtained decides the next field. For dynamic client registration, a URL like `https://auth.abc123.tunnel.anthropic.com/oauth/register` is mandatory, while a connector that uses your own OAuth client must have nothing in **Registration endpoint (optional)**.